**The `/scroll-speed` command in Claude Code**

`/scroll-speed` opens a dialog for adjusting scroll speed interactively in Claude Code's fullscreen rendering, a research preview. Scroll while it is open and you feel each change at once. The keys are:

- `←` and `→` adjust the speed
- `r` resets to the auto-detected default
- `Enter` saves

Steps are whole numbers up to 10. Terminals that support finer control also get quarter steps down to 0.25. The command isn't available in the JetBrains IDE terminal.